# How to page through every service account with the Claude API

The beta List Service Accounts endpoint, `GET /v1/organizations/service_accounts`, returns its results in pages. These steps collect the whole list. In the commands, `$ANTHROPIC_API_KEY` has to hold an OAuth access token with the `org:admin` scope, since the endpoint does not accept Admin API keys.

1. Choose a page size with the optional `limit` query parameter. It accepts values from 1 to 100 and falls back to 20 when omitted.

2. Request the first page without a `page` parameter:

```bash
curl "https://api.anthropic.com/v1/organizations/service_accounts?limit=100" \
    -H 'anthropic-version: 2026-10-21' \
    -H "Authorization: Bearer $ANTHROPIC_API_KEY"
```

3. Read the two members of the response. The `data` array holds `BetaServiceAccount` objects, and `next_page` holds a string or null.

4. If `next_page` is a string, save it as `$CURSOR` and send it back as the optional string parameter `page`. The cursor is opaque, so copy it from the previous response instead of building or interpreting it:

```bash
curl "https://api.anthropic.com/v1/organizations/service_accounts?limit=100&page=$CURSOR" \
    -H 'anthropic-version: 2026-10-21' \
    -H "Authorization: Bearer $ANTHROPIC_API_KEY"
```

5. Repeat step 4 until `next_page` comes back null, which means there are no further results.

The collected list contains only unarchived service accounts, because `include_archived` defaults to false. Adding `include_archived=true` to the query brings archived ones into the results.